Tomás runs developer tooling at a game studio. The studio's relay server drops every request header that is missing from its allowlist, and he is about to point Claude Code at it. He wants the list right the first time.

The relay is an LLM gateway, and Tomás is using the Anthropic Messages format, which Claude Code selects with one variable:

```bash
export ANTHROPIC_BASE_URL=https://gateway.example.com
```

In this format Claude Code calls `/v1/messages`. It also calls `/v1/messages/count_tokens`, which is optional for the gateway to implement. The gateway must forward the `anthropic-beta` and `anthropic-version` request headers unchanged, so both go on the allowlist. `Authorization` must be forwarded unchanged too when a claude.ai login authenticates the request to Anthropic, so Tomás adds that header for the developers who connect that way.